**Gateway traffic that still counts against a claude.ai subscription**

A developer might see Claude Code requests flowing through the company's LLM gateway and still be subject to claude.ai subscription usage limits and billing. That combination is expected in one configuration. The machine has a saved claude.ai login, and nothing has taken its place, because neither a gateway credential nor company sign-in is set up. The only change made was setting `ANTHROPIC_BASE_URL`, which redirects requests to the gateway without swapping the credential.